A developer who wants a Zoom meeting inside a web app quickly, with the standard Zoom UI and minimal customization, is the case that the Zoom plugin's skill for the Zoom Meeting SDK for Web assigns to its full-page option. Participants see the same interface as in the Zoom Web Client, and the meeting occupies the whole page of the host application. That option is called Client View.